**Q: Why did the toml migration rulebook ban JavaScript's built-in Date? Did using it actually break anything?**

It broke four behaviors. The run1-toml difference report in Anthropic's code-migration-kit-with-claude-code repository ruled "rulebook right," decisively, under the S2 rule "do NOT use JS Date." Translation A, the rulebook-based port of toml 0.10.2's `encoder.py`, used tz.ts class stubs holding components plus a raw offset, which could reproduce Python outputs such as `2020-01-02T03:04:05+02:00` and naive datetimes.

Translation B, the scratch baseline, used JS `Date`, whose `toISOString()` always gave UTC with milliseconds, as in `2020-01-02T01:04:05.000Z`. As a result, non-UTC offsets were rebased, naive datetimes were impossible, date-only and time-only types were unrepresentable, and the `_dump_time` local-time rule was dropped.